Ravi is adding a cache to his gateway so that it stops asking servers for the same tool menus. He stalls on one decision: store a copy per connection, or one copy per server address?

Others met the same question with the Model Context Protocol (MCP), as SEP-2567 (created 2026-03-11, Final) documents. The Python SDK's design issue for client-side list caching (python-sdk#2108, February 2026) left open "what is the cache key — per-session or per-server-URL?" Gateway implementers shipped per-session caching (agentgateway#1510, April 2026) because the spec did not let them assume that a list stayed valid across sessions.

SEP-2567 removes sessions, so results such as `tools/list` no longer vary by session. The proposal describes caching as workable when a list depends only on the server deployment and the authenticated principal, so Ravi's cache should account for both. The current MCP specification has the authoritative rules.